**Turning an impression of a test set into a number**

An engineer who has assembled eval inputs for a Claude application may sense that the set leans toward short questions. Reported as a feeling, or smoothed over as "looks reasonable," that impression gives the app's owner nothing to check. Reported as "34 of 50 inputs are a single sentence," it can be verified against the cases and acted on. Any observation offered about an eval's input set is meant to be quantitative in this way, using counts, specific cases or measured scores.